**Surviving an interruption mid-loop**

A session that is improving a Claude-powered app against an eval may be cut off, so progress is saved as each round finishes. Scores alone aren't enough when a separate long-lived session proposes the changes. Rebuilding that proposer needs the traces and scores it received plus its reasoning per change, all stored in the loop's flow directory. The next session picks up the loop by reading `_state.json` and the `vN/` round directories.